The `custom-connector` skill in Claude for Manufacturing begins its search for access by checking whether the system's vendor has already shipped an MCP server. Vendors often do this quietly, the skill says, without announcing it anywhere the customer would see. It calls this the most common good outcome and also the one most likely to be missed, and it holds that walking an admin through turning the server on is worth more than a week of wrapper code.